**Telling a runner failure from a request failure**

The value `client_error` on a failed Messages tool runner loop points to a failure in the runner itself. Otherwise the value is the error type of the request that brought the loop to an end. Both cases are recorded in the same place in an OpenTelemetry trace: the `error.type` attribute of the `anthropic.messages.tool_runner` span, which comes from the Anthropic SDK.